**Briefing: the Code with Claude session on composing multi-agent systems with skills and MCP**

Anthropic's Code with Claude program lists a session on composing multi-agent systems with skills and MCP (the Model Context Protocol). Its description opens with a design question: "When does logic belong in a tool, a skill, or a subagent?" The session promises a decision framework for answering it, meaning a method for choosing which of those three places should hold a given piece of an agent's logic.

The format is hands-on. The description tells attendees, "You'll learn the decision framework by doing." Participants do not begin from an empty project. They inherit an existing inventory agent that runs to 402 lines, and they decompose it live, splitting it into parts, on Claude Managed Agents.

Measurement is built into the exercise. After every change, participants run evals, short for evaluations, "to see what flips." The checking therefore happens repeatedly during the decomposition rather than once at the end.

The session page is at https://claude.com/code-with-claude/session/sf-ext-compose-multi-agent-systems-with-skills-and-mcp.